A junior developer's first health-records service answers every request that works with the same success code, whether the caller fetched a patient, added one or removed one. His reviewer asks him to tell these cases apart.

The fhir-developer-skill in Anthropic's anthropics/healthcare repository, a guide to building FHIR APIs, gives three success codes:

| Code | When to use |
|---|---|
| `200 OK` | Successful read, update, or search |
| `201 Created` | Successful create (include `Location` header) |
| `204 No Content` | Successful delete |

His read, update and search handlers can keep `200 OK`. The create handler changes to `201 Created` and must also send a `Location` header; the skill counts a missing `Location` header on create among its common mistakes. The delete handler changes to `204 No Content`. The skill's FastAPI example sets the create code in the route itself with `@app.post("/Observation", status_code=201)`.